**Q: Just added an MCP server to my agent on Claude Managed Agents. Must I duplicate my Ruby `agent.tool_use` handler for MCP calls?**

A: One branch can cover both. Built-in tool calls arrive as `:"agent.tool_use"` and MCP tool calls as `:"agent.mcp_tool_use"`, and Ruby's pattern matching lets you join them with `|`. For either type, `event.name` is the tool's name and `event.evaluated_permission` shows whether the call is waiting for approval.

```ruby
case event.type
in :"agent.tool_use" | :"agent.mcp_tool_use"
  puts "\n[Using tool: #{event.name}]"
  if event.evaluated_permission == :ask
    # paused: send a user.tool_confirmation for event.id
  end
else
  # other event types
end
```

When the value is `:ask`, reply through `client.beta.sessions.events.send_` with `"allow"` or `"deny"`. Base that on a person's decision or on your own rule, and deny when the run is unattended.